A QA engineer for a tax-preparation helper wants proof that history edits get flagged. She takes a Claude Fable 5.1 conversation, alters an early message, and replays it to Claude Haiku 5.5 to keep the test small. The response lists only `model_binding_mismatch` for the Fable thinking blocks.

The order of checks in preserved thinking explains the result. For each replayed `thinking` block, the Claude API first runs the model check: does the current model read blocks from the model that produced this one? Only afterwards comes the prefix check: is the conversation before the block unchanged? Claude Haiku 5.5 does not read blocks from any Claude Fable model, so those blocks drop at the first stage and are never judged for edits.

To exercise edit detection, her test must replay the conversation to a model that reads the blocks, such as Claude Fable 5.1.